**Plan: send images by URL at first, then convert them to base64 once a chat runs long. Any catch with Claude's thinking blocks?**

The conversion is the catch. Under preserved thinking, the Claude API verifies that the conversation before a replayed thinking block is unchanged, and switching an earlier image or document block from a `url` source to another source is itself an edit.

Make the choice up front. When media will be referenced across turns, send it as a `file_id` or as base64 starting with the very first request. That also protects you from a URL whose bytes differ from the first fetch, which the check reports as `media_content_changed`.